Samira has spent twenty minutes trying different sequences. The Claude Code plugin she wants brings in a dependency, and the install is refused with `"<plugin>" was not installed: it would share its folder with "<other>"`, where the other plugin is that very dependency. Installing one before the other gets her no further.

No install order helps here. Both plugin ids arrive in one install and map to the same folder on disk, which happens when ids match once `.` and `@` are written as `-`, or, on macOS and Windows, when they differ only in capitals.

Only a maintainer of the marketplace, the catalog that lists the two plugins, can fix it, by renaming one of them. When the two come from different marketplaces, a maintainer of either one can. Samira's useful step is to send a maintainer the message.